**A setting that reverts with no line in the plan**

Two surprises can follow from removing a nested key from a Managed Agents file. First, the sync may see nothing to do, leaving the previous value live. Later, an unrelated update to the same resource may put that key back to its default while the printed plan says nothing about it. Stating the wanted value explicitly avoids both, even if it equals the default; an empty `{}` is not a substitute. This applies to `ant apply` in the Anthropic CLI for keys like `default_config` and `permission_policy`. Only `metadata` keys are noted as removable by deletion.